Amara runs automation for a chain of bakeries. Months ago she fixed one of her agent's abilities to a particular release. She now plans to delete that line and tidy the order of the list, and she wants to know what will happen.

Her agent is an `anthropic_beta_agent`, the Claude Managed Agents resource in the public beta Anthropic Terraform provider, and its `skills` list names the skills available to it. Both `skills.anthropic` and `skills.custom` entries accept `version`, a String giving the version to pin, which defaults to latest if omitted. Removing `version` from the configuration keeps the current value, so that deletion alone does not move her skill. Editing or moving the list entry can reset it, however, so her reordering carries a risk. If Amara needs that exact release, she leaves `version` written in the entry.